**Reinstating an effort level without harming retained thinking**

Compaction on `claude-mythos-5-1` summarized away an effort level, and you want it back while the turns after the block keep their thinking. Position decides the result. Inserted ahead of or among those kept turns, the reminder invalidates all kept thinking downstream of it. The safe slot on the Claude API (beta `compact-2026-09-04`) is last: block, kept turns, new `user` message, then the reminder. From then on, those entries stay fixed and fresh turns go below. Instructions and tool changes are restated the same way, in a `role: "system"` message.